The `subtype` attribute of `ResultError` (Python Agent SDK, `claude-agent-sdk`, 0.2.140 or later) reads differently for two kinds of failure. If the final request failed, `subtype` is `"success"` and the cause is in `terminal_reason`, for instance `"api_error"` for an API error. If the run hit a limit you set, such as `max_turns` or `max_budget_usd`, it is an `error_*` value like `"error_max_turns"`. Check `data["stop_reason"]` before either attribute.

```python
def hit_limit(e: ResultError) -> bool:
    return e.subtype == "error_max_turns"
```